**Q: I assumed prompts only shape Claude's reasoning before its first response. Once tools start running, it's out of my hands?**

It's still steerable. Thinking that happens between tool calls is called interleaved thinking, and your prompt can guide it just as it guides thinking before a response. Reflection after tool use is one of the places thinking helps most, so ask for it:

```text
After receiving tool results, carefully reflect on their quality and determine optimal
next steps before proceeding. Use your thinking to plan and iterate based on this new
information, and then take the best next action.
```

The prompt asks Claude to judge the results, replan with what it learned, and then act.